**My agent calls four tools through the Claude Messages API, and reasoning shows up after only some of the results. Who decides when it stops to think?**

Claude does. Thinking between tool calls is called interleaved thinking, and it is one part of adaptive thinking, the mode set with `thinking={"type": "adaptive"}` on models such as Claude Opus 5.6. Under adaptive thinking, Claude judges whether a given tool result needs more thought, so thinking after a result is possible but not guaranteed. On adaptive-thinking models like Opus 5.6, it is often skipped when the next call is obvious.

If the agent moves on too quickly, raise effort or add a line like this to the system prompt:

```text
After each tool result, reflect on what it shows and plan your next step before you act.
```